**Server-tool rate limits in the Messages API**

Server-tool rate limits apply to tools that run on the API side, such as `web_search`, `web_fetch` and `code_execution`, and they are separate from model token limits. Exhausting them does not raise an API error. Instead, `too_many_requests` appears as a tool-result error inside the response. In the Claude Cookbook's agentic search harness, which runs `claude-sonnet-5-5`, Claude usually retries the throttled call within the code-execution sandbox, so the client code may see no exception at all.